Andre has a long migration running in a background session of Claude Code. He decides Claude's automatic memory would help and tries to switch it on from that session, but he can't. He wonders whether his settings are damaged.

They aren't. Claude Code 2.1.285 changed the `/memory` command on September 29, 2026 so that Auto-memory can no longer be turned on from two kinds of session: a background session, and a session that one of Claude Code's own tools started. The restriction goes one way only, since turning Auto-memory off from those sessions still works.

To enable it, Andre opens a session himself, one that isn't in the background, and runs `/memory` there. If he later wants Auto-memory off while he is in the background session, he can do that on the spot with the same command.